**Q: I keep one big library of trial papers, so I planned to symlink it into a single Clinical Trial Forecast folder and reuse that folder for every trial. That works, doesn't it?**

Neither part will work as you intend. Anthropic's Clinical Trial Forecast skill ignores symbolic links and hidden files, so your papers have to be copied into the run folder. Reusing the folder is also a problem: a run resumes from whatever it finds in `outputs/`, which is why each trial needs a new run folder. Watch the location you choose as well. The folder's full path may contain only letters, digits and the characters `. _ - /`, so a path with a space in it is not allowed.